**Our users watch a blank screen while Claude Fable 5.2 runs tool after tool. It doesn't even announce what it's starting. Where do I begin?**

Both behaviors are known. During long stretches of tool calls, Claude Fable 5.2 sometimes produces little text for the user, and it may issue its first tool call without stating its intent.

Before rewriting prompts, confirm that your client is receiving the model's updates. The notes it writes between tool calls arrive as `thinking` blocks that have empty text under the default display setting, so updates may exist that your interface never shows. How much effort to spend here depends on your product: frequent updates count most in interactive settings, which is what you're describing.